**Normalizing tool arguments in place alters the history**

A tool runner may need cleaned-up arguments, such as trimmed strings or converted types. If the cleanup overwrites the stored call, the Claude API receives a different `tool_use.input` from the one it returned, and preserved thinking breaks. This Python line, where `normalize` is an application helper and `block` a stored `tool_use` block, shows the mistake:

```python
block["input"] = normalize(block["input"])  # wrong: edits what gets replayed
```

Give the normalized version to the tool only and leave the stored input as received. The diagnosis for getting this wrong is `tool_use_rewritten`, kind `blocks_modified`.